# Troubleshooting: Claude API Rejects a Web Search or Web Fetch Request

Web search and web fetch are server tools, executed by the Claude API. Several mistakes in their tool definitions cause the request to be rejected.

**Symptom: a validation error says to set `allowed_callers`.**
This field controls whether a tool is called directly by Claude (`"direct"`), from inside a code execution container (for example `"code_execution_20260120"`), or both. The `_20260209` web tools default to the code execution caller only, whereas earlier versions default to `["direct"]`. On a model that does not support programmatic tool calling, the `_20260209` versions need the direct caller stated explicitly:

```json
{
  "type": "web_search_20260209",
  "name": "web_search",
  "allowed_callers": ["direct"]
}
```

**Symptom: the request fails when a `code_execution` tool is listed beside a `_20260209` or later web tool.**
Code execution versions older than `code_execution_20260120` are refused alongside these web tools. Upgrade the entry. If it was added only for dynamic filtering (the filtering of search results through code), remove it, since the API provisions code execution for that purpose automatically.

**Symptom: a 400 `invalid_request_error` after editing a domain list.**
Look for an invalid format in `allowed_domains` or `blocked_domains`. Both `*.example.com` and `ex*.com` are invalid because wildcards cannot sit in the domain. `example.com/*` is accepted because its wildcard is in the path.

**Symptom: a well-formed `allowed_domains` entry is still refused.**
Compare the list with the organization-level restrictions in the Claude Console. The request's allowed list has to be a subset of the organization's allowed list, and anything outside it produces a validation error. If the list contains a domain that the organization blocks, the `400` error names the conflicting entries.